**Reference entry: the `clear_at` field on Claude system messages**

*Applies to:* messages with `role: "system"` inside the `messages` array of the Claude Messages API.

*Status:* beta. Requests need the `mid-conversation-system-clear-at-2026-08-21` beta header.

*Availability:* the models and platforms that accept other mid-conversation system messages. The model IDs are `claude-fable-5-2`, `claude-mythos-5-2`, `claude-fable-5-1`, `claude-mythos-5-1`, `claude-fable-5`, `claude-mythos-5`, `claude-opus-5-6`, `claude-opus-5-5`, `claude-opus-5`, `claude-sonnet-5-6`, `claude-sonnet-5-5`, `claude-haiku-5-5` and `claude-opus-4-8`. The platforms are the Claude API, Amazon Bedrock (on bedrock-runtime, through InvokeModel only and not Converse), Claude Platform on AWS, Claude Models on Google Cloud (Anthropic managed or Google managed) and Microsoft Foundry.

*Values:*

| Value | Effect |
|---|---|
| `"never"` | The default. The message renders at its position on each request that contains it. |
| `"next_user_message"` | The message becomes turn-scoped. |

*Terms:*

- A message **renders** when the model receives its text.
- A **turn-scoped** system message reaches the model for a single turn and afterward remains in the history without costing tokens.
- A turn-scoped message is **cleared** once a later user message exists. It keeps its slot in the array, yet it contributes no text and no input tokens. That holds for the request on which it clears and for all requests after it.

*Rendering test:* look at the entries that come after the turn-scoped message in `messages`. If none has `role: "user"`, the text renders. If at least one does, it is cleared. The content of that user message makes no difference, so a user message made up only of `tool_result` blocks clears it just as typed text would.

*Shape:*

```json
{
  "role": "system",
  "clear_at": "next_user_message",
  "content": "Answer in a single paragraph this time."
}
```